**Briefing: Reported Results of Zencoder's Claude Code SDK Integration**

*Subject.* Zencoder builds AI coding agents for professional software teams. The figures below are those reported in Anthropic's customer case study on Zencoder, which refers to the toolkit as both the Claude Code SDK and the Claude Agent SDK.

*Scope of the integration.* Zencoder put the SDK into its entire agent suite, which falls into three groups:

- coding and unit testing agents;
- specialized agents for tasks such as migrations, documentation and team-specific workflows;
- Zentester, its end-to-end testing agent, which validates entire user flows through UI test automation.

*Code churn.* The case study reports a 2x reduction in AI code churn. The baseline for that comparison is Zencoder's own previous best solution. The stated cause is that the code produced was more accurate and so required less rework.

*Scale.* With Claude, Zencoder processed more than a million lines of code across multiple repositories simultaneously. The case study also credits the SDK with helping Zencoder create agents that have deep multi-repository awareness, able to understand architecture and track dependencies.

*Productivity.* The gains are described as double-digit. The case study attributes them to enabling AI-first development on production codebases and not only on prototypes, and it notes that real-life production code is where developers spend most of their time.